After the desktop app crashed on a designer's laptop, she asked Marco at the help desk whether the brief she had been typing went out with the automatic report. His manager then asked how to stop those reports altogether.

In Claude Desktop on third-party (3P), crash, error, and performance reporting carries diagnostic metadata and never prompt or response content, so the brief was not part of the report. To turn the reporting off, Marco sets the managed-configuration key `disableEssentialTelemetry` to `true`. He should first review the effect on support, because these reports help Anthropic diagnose issues.

How the devices get their configuration matters. With a bootstrap server, this category is off unless the server's response sets the key to `false`. With the Enterprise Admin Console, telemetry categories are switched on the **Telemetry & updates** page. The key doesn't apply where every session runs on a server and none on the device.